**`ending_at`: exclusive, and optional only without buckets**

`ending_at` marks where a query to Claude Platform's beta Usage and Cost Analytics API stops, and the instant it names is not included. When it is omitted, the API picks whichever comes first: the current time, or 31 days after `starting_at`. That default is unavailable once results are split into time buckets, because any request that sets `time_bucket_width` must also send `ending_at`. Requests grouped by claude.ai project or project tag have their own `ending_at` limits.